The session trace URL for Claude Managed Agents (beta `managed-agents-2026-04-01`) has the form `https://platform.claude.com/workspaces/default/agents/sessions/<session_id>`. Its last segment is the `id` returned by `POST /v1/sessions`. The `default` segment is correct when the API key is in the Default workspace; for a key in any other workspace, the workspace ID replaces it.

```
https://platform.claude.com/workspaces/default/agents/sessions/sesn_abc123
```